`stop_reason` deserves a check on every Claude Sonnet 5.6 response in the Messages API. Thinking is billed as output and counts toward `max_tokens` (`maxTokens` in Java and PHP, `MaxTokens` in C# and Go). The limit can run out while the model is still thinking, so a response can stop with `stop_reason: "max_tokens"` before any text appears. In the Python SDK, the value is available on the response object:

```python
print(f"Stop reason: {response.stop_reason}")
```